A technical lead uses one model for every call in a system where a planning LLM divides each task and several others write the parts. Finance wants the cost down, and he wants to keep the quality of the results.

His system follows the orchestrator-workers pattern, which makes N+1 calls: one to the orchestrator that plans and one to each of N workers that execute. The two roles don't have to share a model. To optimize cost against quality, the Claude Cookbook's Python recipe of December 19, 2024 suggests considering Claude Opus for the orchestrator and Claude Haiku for the workers. With that split, the single planning call goes to Claude Opus and the N worker calls go to Claude Haiku. The recipe's `llm_call` helper takes a `model` argument alongside `prompt` and `system_prompt`, so a model can be chosen per call.